The Underperformance point is the first entry under Talking Points & Anticipated Questions in Anthropic's Claude for Financial Advisors pre-meeting template. It holds an honest explanation for the advisor to bring to the client review. The point is conditional: it appears only when the portfolio trailed its benchmark, and in every other case it is omitted from the prep document.